Worktree creation in Claude Code was changed in version 2.1.323 (November 12, 2026) to refuse certain checkouts. The refusal applies when a checkout's `.git` folder is a link or holds hard links. Two examples given were git-new-workdir layouts and copies made with `cp -al`. A plain clone is what to use in their place.